**A successful HTTP status can still hide a decline from Claude Fable 5.2**

Checking only for HTTP errors misses one outcome on `claude-fable-5-2`. Safety classifiers on Claude Fable 5.2 may decline a Messages API request, and the call still returns 200. A client recognizes the case by reading the response's `stop_reason` field, which holds the value `"refusal"` when the request was declined. Status-code handling alone would treat that response as an ordinary success.